Wedding toasts appear line by line in a speech-writing tool, and before building any interface the developer wants a tiny terminal test that shows how each streamed reply ended.

With the Anthropic Python SDK, the test opens a Claude Messages API stream and watches for the `message_delta` event, the only event that provides `stop_reason`, the field explaining why Claude stopped generating:

```python
client = anthropic.Anthropic()

with client.messages.stream(
    model="claude-opus-5-6",
    max_tokens=1024,
    messages=[{"role": "user", "content": "Hello!"}],
) as stream:
    for event in stream:
        if event.type == "message_delta":
            stop_reason = event.delta.stop_reason
            if stop_reason:
                print(f"Stream ended with: {stop_reason}")
```

The check on `event.type` skips everything else, including `message_start`, where `stop_reason` is `null`. The inner `if stop_reason:` prints only when a value is present. Swapping "Hello!" for a real toast request lets the developer see whether 1024 tokens is enough, since `max_tokens` is printed when the limit is reached.